Everyone in a Claude Enterprise organization may find certain features switched off or working differently after an administrator adds an AWS KMS key. Two practices follow from that. Any first trial belongs in a separate organization, since an added key can't be removed, and users should be told afterward which features changed. The feature behind this organization-wide effect is CMEK, or customer-managed encryption keys.